**Can anyone with Claude just add Ask Analytics and start searching Rystad's research?**

No, a Claude account isn't enough. The Ask Analytics connector requires an active Rystad Energy subscription, and that subscription must include the Ask Analytics entitlement. Both conditions apply: the subscription has to be active, and it has to carry that specific entitlement. Users who qualify sign in with their existing Rystad credentials. With that access, Claude can search Rystad Energy's analytics library of research reports, market insights, data commentary and forecasts on their behalf.